The owner of a design agency belongs to two organizations on claude.ai. He made a key for his contractor, and every request the contractor sends for the Claude Desktop settings comes back "not found", even though the address has been checked character by character.

The address is fine. The Admin API endpoint `https://api.anthropic.com/v1/organizations/desktop_config`, which holds the Enterprise Admin Console configuration, returns `404` when the key was created in an organization other than the Claude Desktop deployment's.

As Primary Owner, he signs in at claude.ai, switches to the deployment's organization, goes to **Organization settings > API**, and clicks **Create key**. If `read:desktop_config` and `write:desktop_config` aren't offered, he should check that he is in the right organization. A `404` can also come from a missing `x-api-key` header, a malformed key, or a read before any configuration is saved.